**The Test setup message that no test ran**

**Test setup** checks your bucket while you connect customer-owned storage for Enterprise Frontier Safeguards (EFS, in beta) in the Claude Console. One message it can show says that Anthropic couldn't run the test. The response is to run the test again in a few minutes. If the message keeps showing, tell your Anthropic account team.